**Choosing which sessions can use a bundle's access**

Saving connectors, allowed domains, or credentials in a Claude Tag bundle doesn't make them usable by every Claude Code session, because the bundle has to apply to a session first. This holds for self-hosted sessions that send requests through the self-hosted Agent Proxy, a public beta proxy that you run in your own network. You set the scope on claude.ai: in **Organization settings > Claude Tag**, under **Claude's access**, the **Bundles** tab lists each bundle, and an opened bundle has the switches labeled **Where it applies**.